**My Managed Agents deployment shows a budget amount of "2500" in USD. Did someone set a $2,500 limit?**

No, that limit is $25. In Claude Managed Agents (beta), a budget's amount is a string expressed in cents, so "2500" means $25 and "500" means $5. The deployment object returned by endpoints such as Update Deployment (`POST /v1/deployments/{deployment_id}`) shows the budget like this:

```json
"budget": {
  "max_list_cost": {
    "amount": "2500",
    "currency": "USD"
  },
  "type": "limit"
}
```

Here `type` is `limit`, and `max_list_cost` holds the amount and currency. The budget acts as a spend ceiling for the deployment's future sessions.